The demand-draft skill in the claude-for-legal litigation-legal plugin, once its pre-draft gate is cleared, picks a template: a seed doc if the plugin's `CLAUDE.md` provides one, otherwise a soft template for the demand type. It drafts in chat for review and iterates until the user approves. It then writes two files to the `demand-letters/[slug]/` folder: `draft-v[N].docx`, made with the docx skill, and `checklist.md`, the post-send checklist.